Some re-ranking replies had spaces after the commas and others had none in the recorded Level 3 run of the July 2024 Claude Cookbook guide to retrieval augmented generation, which used Claude 3 Haiku for generation and Claude 3.5 Sonnet as judge. "0,2,7" became `[0, 2, 7]`, and "0, 4, 7" became `[0, 4, 7]`. Both forms parsed correctly because the Python code applies `indices_str.split(",")` and then `int(idx.strip())` to each item. This parsing happens inside the function `rerank_results`.